Untracked files in a Code session's worktree should be committed or moved elsewhere if they are worth keeping. In third-party (3P) deployments of Claude Desktop, v19.9903.0 (2026-12-10) widened the cases in which those files get deleted once the session's pull request has merged. The deletion happens during archiving, whether performed by Claude or by Auto-archive.